**Automating a desktop app and a web portal**

*I've got two chores for Claude: clicking through an old desktop invoicing program, and reading pages on a supplier's website. Which tools should I look at?*

For the desktop program, use the computer use tool, which takes screenshots and controls the mouse and keyboard in a desktop environment. For the supplier's site, use the browser use tool, which navigates, reads, and interacts with webpages in your own browser environment.

Neither one is a server tool. In the Claude API, both are Anthropic-schema client tools: Anthropic publishes the schema and trains Claude on it, and your application carries out every call and returns the `tool_result` to Claude.